A UX researcher hears a customer describe a screen she wishes existed, but the mockup will not be ready for weeks, and by then the conversation is cold. Zapier's Design teams shortened that loop with Claude artifacts, as reported in Anthropic's case study on Zapier and Claude Enterprise. During customer interviews, the designers use artifacts to prototype rapidly, showing design concepts in real time that would normally take weeks to develop. Because the potential user sees the concept during the conversation, the team gets immediate feedback and can iterate on the spot rather than scheduling another round of interviews after the design work is done.